Claude Sonnet 5.6 and Claude Opus 5.6 match on five specifications: a 1M-token context window, 128K max output on the synchronous Messages API, adaptive thinking that is always on, a default effort of `medium` on the Claude API, and a reliable knowledge cutoff of Oct 2026. Adaptive thinking means that the model decides how much to think, steered by effort. Base price sets them apart, at $2 input / $10 output per million tokens for Sonnet 5.6 and $4 / $20 for Opus 5.6.